Cache bypass combined with code-based filtering of fetched pages points to `web_fetch_20260309` among Claude Platform's web fetch versions. Filtering with nothing else points to `web_fetch_20260209`, and response inclusion control for agentic workflows points to the newest version, `web_fetch_20260318`. The shared filtering feature is called dynamic filtering: Claude writes and runs code that discards irrelevant content ahead of the context window. It also carries a shared consequence, because all three versions fall outside Legacy ZDR and EFS ZDR (Zero Data Retention) eligibility by default.